**Designing an approval listener for async tools in Claude Managed Agents**

When a Claude Managed Agents client uses async tools, a request for confirmation holds up just the call that made it. A listener that waits for the session to report idle before showing an approval prompt can therefore miss a pending call entirely. The event such a listener depends on, and the one that might not be sent with async tools, is `session.status_idle`.